Output-token levers come first when a Claude API application is slow because the visible response is long. They are an output shape (a specified form for the reply), structured outputs, and no commentary between tool calls. Faster output comes next, through Fast mode, which costs more, or through a different model. Two risks apply: a shape can cut content that the task needs, and in an agent, shorter replies change what happens next.